**Q: I'm on Claude Max and heard it comes with monthly API credits. Where do I see them, and will API usage end up charged to my plan?**

Monthly API credits, offered for Claude Max, Ultra, and Team plans, are shown in the Claude Console. Open the Console organization that is linked to your plan and go to Settings > Billing, where all credits are listed with their amount and expiry date. Note that this is the Console's billing page; invoices and the payment method for a web subscription are in Claude's own Settings > Billing. As for charges, API usage is never charged to your Claude plan.